Sales channels at a boat builder should all have Claude taking part the same way, yet a newly set up channel shows nothing for that option, even though it picked up its workspace's model.

This is expected in the Claude Tag API, a beta for Claude Enterprise organizations only. The `reply_mode` setting, labeled **How Claude participates** in claude.ai, takes a reply mode object that controls how Claude takes part in the channel. It is the one setting of the six for which only the channel's own value applies. When the channel stores none, the value is `null`.

The developer therefore writes `reply_mode` to each sales channel individually. Resetting needs care as well: sending `null` normally clears a setting so that it is inherited again, but the reply mode has its own rules for that case.